`total_tokens` is the count across all token types in a row from `GET /v1/organizations/analytics/user_usage_report`, the legacy per-user usage report for Claude Enterprise organizations (API key scope `read:analytics`). It is also the value that the default `order_by` sorts on. Alongside it, each row reports `uncached_input_tokens`, `cache_creation` (input tokens for cache creation), `cache_read_input_tokens`, `output_tokens`, `requests` and `server_tool_use.web_search_requests`, the number of web search requests made.